**New to MCP here. I want Claude to be able to do something extra, like run a bit of code to get exact math. Which piece of an MCP server should I build?**

Build a tool. Of the three Model Context Protocol (MCP) primitives (tools, resources and prompts), tools are the one for giving Claude additional capabilities. A tool is a function that the model itself chooses to call. Take a request to calculate the square root of 3 using JavaScript: with a JavaScript execution tool available, Claude automatically decides to use it so that it can give an accurate answer. The model makes that choice on its own and then works with the result.